Which members an organization-owned Plugin is meant for is recorded in its installation settings. An administrator's script that needs to read those settings can ask the Claude platform's organization Plugins API for them, and gets them back newest-created first. The endpoint that does this is List Plugin Installation Settings:

```
GET /v1/organizations/plugins/{plugin_id}/installation_settings
```